**Uncached reads after a rate limit in a Claude Code fast mode session**

Hitting a rate limit can lead to uncached input in Claude Code even though you changed nothing. Claude Code may drop back to standard speed and later resume the faster speed, and the two speeds have their own prompt caches. At each move, any part of the conversation that the new speed lacks in its cache is read without cache hits. These automatic speed changes are treated exactly like manual fast mode toggles made after the first one in the conversation.